On a mind-mapping app's permission screen, where people let Claude reach their account, the allow control is a plain link. A teammate points out that a browser can be tricked into logging in to the wrong account, for example by an emailed sign-in link.

Signing up with Claude from a connector, a Beta Service that can change, calls for three protections so that the displayed account is the one that connects. The allow button becomes a `POST` form covered by cross-site request forgery (CSRF) protection, with a token tied to the session. The form includes the displayed account's ID, and the server continues only when that ID matches the account logged in to the browser's session. On a mismatch, it shows the login page or redisplays the screen for the logged-in account. Other sites must not be able to frame the screen.